Olu's company reaches Claude Fable 5 through Amazon Bedrock from a Java service. A friend whose app calls the native Claude API told him that blocked requests can be retried on Claude Opus 4.8 just by adding a parameter, and Olu wants the same result.

The friend uses server-side fallback, the beta `fallbacks` parameter that makes the API retry a request blocked by Fable 5's safety classifiers on another model. It is available on the native Claude API and Claude Platform on AWS. It is not currently available on Amazon Bedrock, Vertex AI, Microsoft Foundry or the Message Batches API.

For those, the Anthropic SDKs for Python, TypeScript, Go, Java and C# ship a refusal-fallback middleware that does the retrying in the client, so Olu can use the Java SDK's version. The middleware also suits anyone who simply prefers the fallback logic to live in the client.